**Is the Admin API the only way to manage workspaces on Claude Platform on AWS? A teammate told me I'd have to script it even for a one-off change.**

Your teammate is mistaken: scripting is optional. Workspaces on Claude Platform on AWS can be created, updated or archived in three places:

- The Admin API
- The AWS Console
- The Claude Console, if you have the Admin role

For a one-off change, either console will do. The Admin role condition applies to the Claude Console route, and opening the Claude Console also requires the IAM action `aws-external-anthropic:AssumeConsole`. The Admin API is the programmatic option, which fits provisioning automation such as a CI/CD pipeline that sets up workspaces.